Recurring mistakes and preferences shared across a team are examples of patterns that stay out of view within any one agent session. According to Anthropic, Claude Managed Agents can bring them to light through a review of past sessions together with the agent's saved memory. That review is called dreaming, and it was announced as a research preview on May 6, 2026.